**Profile first, workspace second**

Order matters when a platform offering Enterprise Frontier Safeguards (EFS) reserves a workspace for one customer. Start by creating that customer's user profile, through the API if the Claude Console shows no **Add user profile** control. One or more profiles must exist for the checkbox labeled **Use this workspace exclusively for one of your customers**. A checkbox that stays hidden after the profile exists is something to raise with the Anthropic account team.